The backend of a mobile banking app has a long test suite, and the engineer wiring it to Claude wants the agent to keep working during a run. She looks for a flag that marks the tool as slow. With async tools on the Claude Messages API (Claude Opus 4.8 and newer), the definition carries no such flag. It stays ordinary, with `name`, `description` and `input_schema`:

```json
{
  "name": "run_tests",
  "description": "Run the test suite of one package. A run takes minutes.",
  "input_schema": { "type": "object", "properties": { "package": { "type": "string" } }, "required": ["package"] }
}
```

Here `package` is a required string. What makes a call async is the application's answer: a `tool_result` block with `status: "running"`, followed later by another result for the same call. The request also declares `{ "type": "wait_20261101", "name": "wait" }` in `tools`. Only custom tools that the request defines can have async calls.